**Why child-group members may be missing in Claude**

In an identity provider, a person might belong to a child group that sits inside a larger parent group, yet not appear under the parent group in Claude Enterprise. The cause is that Claude disregards nesting and recognizes only direct members during SCIM group sync. The outcome varies by provider: one that flattens nested memberships ahead of the push sends that person as a direct member, so they do appear. Looking up how the specific provider handles SCIM settles what to expect.